Open questions in the Brand Voice plugin's scoring methodology get their priority from a guideline section's confidence level and the type of problem found. Low confidence plus a conflict produces a High Priority open question. Low confidence plus a gap produces a Medium Priority one, and Medium confidence plus a minor inconsistency produces a Low Priority one. Every open question includes a recommendation that, if confirmed, would raise the section's confidence score. Brand Voice is a Tribe AI plugin for Claude Cowork that generates brand guidelines.